`qbo_accounting_get_ap_aging_summary` is the QuickBooks call that summarizes accounts payable (AP) in aging buckets. According to Trap 6 of the QuickBooks report traps file in Anthropic's Small Business plugin, it subtracts a vendor's credits, meaning credit memos, overpayments and returns, inside those buckets and does not show them separately. One vendor with a large credit can pull a whole bucket below zero, and the report's overdue total follows. The file's example is an overdue total of USD -10,976.21.